Daniel, the head of IT at a consulting firm, gets a request from the finance team to add a planning-platform connection to Claude. A colleague argues that appearing in the marketplace means Anthropic has guaranteed how the tools behave, and Daniel wants to check that before approving.

The Abacum plugin's page in the Claude marketplace says otherwise. Its warning reads: "Only use plugins from developers you trust. Anthropic does not control which tools developers make available and cannot verify that they will work as intended or that they won’t change." The reason for the caution is in that second sentence: the developer decides which tools are offered, and they may change. Daniel's decision therefore depends on whether his firm trusts the plugin's developer, and the tools listed today may not stay the same.